**Q: We're building a general support chat on the Claude API where customers can ask about anything. If I give Claude a search tool, what do I gain and what does it cost me?**

A search tool fits that kind of feature. Claude decides when to search and can do it several times, so for "My blender broke. Can I return it, or is it covered by the warranty?" it can search for returns and then search again for the warranty. The cost is extra requests. Each time Claude asks for a search, your app has to send another request with what the search found. Even one search takes two requests instead of the single request needed when your app searches first, so the customer waits longer.